**Putting a watermark on every page of a PDF**

Watermarking a whole document takes three steps in Python. First, load the watermark page with `PdfReader("watermark.pdf").pages[0]`. Next, loop over the document's pages, calling `page.merge_page(watermark)` and then `writer.add_page(page)` on a `PdfWriter`. Finally, open the output file in `"wb"` mode and call `writer.write(output)`. The library doing this work is pypdf, and the recipe comes from the `pdf` skill in the research-agent demo of anthropics/claude-agent-sdk-demos.

```python
from pypdf import PdfReader, PdfWriter

watermark = PdfReader("watermark.pdf").pages[0]
reader = PdfReader("document.pdf")
writer = PdfWriter()

for page in reader.pages:
    page.merge_page(watermark)
    writer.add_page(page)

with open("watermarked.pdf", "wb") as output:
    writer.write(output)
```